Reading an attribute off an error's request or response works the same before and after upgrading the `anthropic` Python SDK from 0.x to 1.x. Testing or declaring the object's class is different, because the SDK's HTTP types now come from the `httpx` fork `httpx2`. An error handler annotated with the old request, response, headers or URL class, or one that runs `isinstance` against it, is updated to `httpx2.Request`, `httpx2.Response`, `httpx2.Headers` or `httpx2.URL`.

```python
import httpx2

def describe(request: httpx2.Request, headers: httpx2.Headers) -> None:
    ...
```